# Design note: a context meter for a TypeScript Agent SDK app

**Goal.** The app shows a small meter that refreshes often and a detail panel that opens on request. Both read `getContextUsage()` from `@anthropic-ai/claude-agent-sdk`, which returns an `SDKControlGetContextUsageResponse`.

**Version floor.** The design passes the method's optional `detail` argument, which picks how Claude Code counts each context category and accepts `'full'` or `'summary'`. The argument needs Agent SDK v0.3.257 or later, so that release is the minimum.

**Meter.** The meter calls the method with `{ detail: 'summary' }`. In this mode the answer comes from the last response's usage and local estimates, so a refresh triggers no token-count requests. The per-category numbers are approximate, and the interface labels them as estimates.

**Detail panel.** The panel uses the default, `'full'`. With that setting the response includes the payload Claude Code renders for `/context` in an interactive session. Besides token counts, it has the display fields Claude Code draws its usage grid from, such as `color` and `gridRows`, and the panel can reuse them.

```typescript
// q is the Query object that query() returned
const meter = await q.getContextUsage({ detail: "summary" });
const panel = await q.getContextUsage({ detail: "full" });
const grid = panel.gridRows;
```

**Effect on cost tracking.** The app's cost tracker reads the message stream. Opening the panel makes Claude Code count each category with token-counting API requests, and these don't appear in that stream, so the tracker won't record them. Token counting isn't billed on the Anthropic API.